Dmitri, on call for a game studio, rolls out a routine upgrade of the server that developers sign in to from Claude Code. It ran fine yesterday, and now it dies at startup with `SSLV3_ALERT_ILLEGAL_PARAMETER`.

From v2.1.354, Claude apps gateway opens TLS connections with a P-384 key exchange in place of X25519. When a server or proxy closes or ignores those connections, the gateway exits at startup with one of three errors:

- `Client network socket disconnected before secure TLS connection was established`
- `outgoing request timed out after 3500ms`
- `SSLV3_ALERT_ILLEGAL_PARAMETER`

Since the failure began with the upgrade to v2.1.354 or later, Dmitri goes back to X25519 by adding this line to the gateway's environment variables:

```bash
CLAUDE_GATEWAY_KEY_EXCHANGES=X25519MLKEM768:X25519:P-256:P-384:MLKEM1024
```